An Admin at an architecture studio on a Claude Team plan hears from a drafter who thinks someone else has gotten into his account. She wants his open sessions ended in a few clicks. The beta "Sign out everywhere" action, available on Claude Team and Enterprise plans, does this from settings:

1. Go to Organization settings > Members.
2. Click the three-dot "..." menu to the right of the drafter's name.
3. Select "Sign out everywhere."

Roles limit who can be targeted. Nobody can use the action on their own account, and the Primary Owner can't be signed out this way. An Owner can be signed out only by another Owner, so if the worried colleague had been one of the studio's Owners, this Admin would have needed to ask a different Owner to do it.